A TLS handshake failure in MCP Tunnels (private beta), Anthropic's encrypted link from Claude to MCP servers in a private network, calls for four certificate checks:

- The server certificate has not expired. Its validity is 90 days.
- The certificate's SAN (subject alternative name) matches `*.<tunnel-domain>`.
- The CA certificate is registered with Anthropic via the API.
- On Docker Compose, UID 65532 can read the certificate files.